On a long train ride with weak Wi-Fi, Henrik is rebuilding the Claude Agent SDK for Python again and again while he tests a packaging change. Each run waits on a download of the Claude Code CLI that he already has. At the end of the day he also removes the leftover bundled CLI by hand.

Two flags of the build script `scripts/build_wheel.py` address these chores:

```bash
# Skip CLI download (use existing)
python scripts/build_wheel.py --skip-download

# Clean bundled CLI after building
python scripts/build_wheel.py --clean
```

With `--skip-download`, the script does not download the Claude Code CLI and uses the existing one, which suits his repeated builds on the train. With `--clean`, the script cleans up the bundled CLI after building, which replaces his manual tidying.